# The seat model on Claude Enterprise plans

A seat on a Claude Enterprise plan gives one person access to Claude under the organization's plan. Usage-based Enterprise plans have exactly one kind of seat, called the **Enterprise seat**. It is priced per user per month and billed annually, and it covers Claude on web, desktop and mobile together with Claude Code. An Enterprise plan requires a minimum of 20 seats.

New Enterprise plans use this single-seat model, with one exception. HIPAA-ready Enterprise organizations are provisioned with two separate seat types, **Chat** and **Chat + Claude Code**, and they are not eligible for the single Enterprise seat billing model.

Two legacy arrangements still exist in older organizations. Some were provisioned before the transition with Chat and Chat + Claude Code seats, and others have **Standard** and **Premium** seats. New contracts can no longer include Chat-only seats or Standard/Premium seats, and both legacy plan types move to the single Enterprise seat at their next renewal. HIPAA-ready organizations stand outside that transition and keep their separate Chat and Chat + Claude Code seat types.

One rule is the same for every seat type, current or legacy. Each seat is assigned to one named individual, and only that person may use it. In practice, only the assigned user may sign in to the account, users can't share login credentials or let others use their account, and nobody may use another user's account to get around their own spend limits or usage limits. The rule covers Chat, Chat + Claude Code, Standard and Premium seats just as it covers the Enterprise seat.